On his first day at a logistics firm, Oluwaseun launches Claude Code, chooses his claude.ai account, and watches the browser stop on "Couldn't finish loading". He retries in another browser with the same result.

The company proxy is the likely cause. The claude.ai page where a user authorizes Claude Code loads its scripts from `assets-proxy.anthropic.com`, and if a proxy blocks that host, claude.ai account sign-in can fail with this message.

His ticket to IT should ask for these hosts to be allowlisted:

- `claude.ai`, for claude.ai account authentication.
- `claude.com`, because sign-in opens a `claude.com` page in the browser that redirects to `claude.ai`. Pre-approved WebFetch documentation lookups also reach this host from the CLI.
- `assets-proxy.anthropic.com`, for the authorization page's scripts.

Sign-in also requires `platform.claude.com`, which handles OAuth token exchange, refresh, and revocation for claude.ai accounts.